**Q: I'm organising a run of "Ship Your First Managed Agent". Each attendee gets their own handle, so one person can't touch another's resources on our shared key. Have I got that right?**

No. The handle, a per-user label that the workshop app puts in the name of every agent, environment, skill and memory store, keeps things apart by name only. The README is direct about the limit: "A shared key is still a shared key. Anyone holding it can read or delete anything it can reach."

Its advice to organisers has three parts. Create the Anthropic API key in a workspace used only for the workshop, set a spend limit, and delete the key afterwards.